**Q: Am I right that `/architecture` in Anthropic's knowledge-work engineering plugin ends with an actual recommendation and doesn't just list options?**

That's correct. The `/architecture` command of the engineering plugin in anthropics/knowledge-work-plugins produces a structured ADR, the document format in which it records an architecture decision, and that document has options analysis, trade-offs and a recommendation. The command can create a new architecture decision or evaluate one. A design question can be typed straight after it:

```
/architecture Should we use a message queue or direct API calls between services?
```

For that prompt, the ADR would analyze the options, weigh their trade-offs and recommend a choice.